**Q: How do I pull the audio from the first clip in QuickDesign's UGC pipeline, and is it always needed?**

The QuickDesign plugin's UGC video pipeline extracts Segment 1's audio for voice continuity, so that later segments can match the same voice. It gives a CLI command and a raw ffmpeg fallback:

```bash
quickdesign video extract-audio <seg1.mp4> -o <seg1-audio.mp3>
# OR raw ffmpeg fallback:
# ffmpeg -y -i <seg1.mp4> -vn -acodec libmp3lame -q:a 2 <seg1-audio.mp3>
```

The step is mandatory whenever the video has more than one segment, and single-segment videos skip it. In a multi-segment plan it runs only after the user approves Segment 1 at the visual-approval gate.